For legal research, contract analysis, agreement drafting and workspace management inside Claude, the Claude marketplace lists a plugin built around those four tasks. A user who wants a legal question researched, a contract examined, an agreement written or a set of legal materials kept in order can find it at claude.com/marketplace/plugins/ai-lawyer. That plugin is called AI Lawyer.